The QuickDesign skill, found in the quickdesign plugin of anthropics/claude-plugins-community, explains why Claude should not strip or paraphrase a user's script in a video prompt. According to the skill, the video models Seedance, Kling and Veo3, when used with native audio, generate dialogue audio that matches the quoted speech in the prompt. If the script is replaced with a description such as "speaking enthusiastically", the skill says the result is ambient sounds or wrong content.